A prompt asking you to allow access to a simulated device might appear in Claude Code Desktop on macOS the first time Claude uses that device. Claude's work on the device consists of installing your app, tapping through its screens, and reading what is displayed, which lets it confirm that its own changes work. All of this happens in view, in the public beta iOS Simulator pane next to the conversation.